`zoom-apps-sdk` is the skill in the partner-built Zoom plugin for Claude that covers the in-client app model and APIs. The Query Routing Playbook, which the plugin's `zoom-general` skill uses for routing, sends a query to `zoom-apps-sdk` on one signal: the app runs inside the Zoom client. This route is the last of the eight rows in the playbook's routing table. The plugin is part of Anthropic's knowledge-work-plugins repository on GitHub.